**We're on Claude Platform on AWS. I was going to list External Storage by hitting `api.anthropic.com` with a Bearer API key. Is it the same call?**

The path and the two version and beta headers match, but the host and authentication differ. On Claude Platform on AWS, the beta List External Storage request goes to the regional AWS host and is signed with AWS SigV4 (AWS request signing) instead of a Bearer API key:

```bash
curl https://aws-external-anthropic.$AWS_REGION.api.aws/v1/organizations/external_storage \
    -H 'anthropic-version: 2026-10-21' \
    -H 'anthropic-beta: efs-2026-10-01' \
    --aws-sigv4 "aws:amz:$AWS_REGION:aws-external-anthropic" \
    --user "$AWS_ACCESS_KEY_ID:$AWS_SECRET_ACCESS_KEY" \
    -H "x-amz-security-token: $AWS_SESSION_TOKEN" \
    -H "anthropic-workspace-id: $ANTHROPIC_AWS_WORKSPACE_ID"
```

The region appears in both the hostname and the `--aws-sigv4` string. Your AWS access key ID and secret go in `--user`, the session token goes in `x-amz-security-token`, and the workspace ID goes in `anthropic-workspace-id`.